How soon a self-hosted Claude Managed Agents session gets a running pod on Kubernetes depends on which Agent Sandbox controller the cluster uses. With the GKE add-on nothing waits in advance, so the first work item of a session triggers the sandbox's creation, a step observed at roughly eight seconds on a GKE Sandbox node with the image already pulled. Clusters on the upstream controller instead hold two pods ready by default. That ready set is called the warm pool, and the `cma-sandboxes` Helm chart controls its size through `sandbox.warmPoolSize`.